**Deck's done in Beautiful.ai MCP. How do I get it out of the chat?**

You have three routes. A presentation made with Beautiful.ai MCP, the Beautiful.ai connector in the Claude marketplace, can be exported as a file, shared, or opened in the editor. For export, the listing names two formats: PDF and PowerPoint. The connector's tool list has matching entries, including `export_presentation`, along with `create_public_link` and `create_password_protected_link`. So if a colleague wants a PowerPoint file, export to that format; if you'd rather keep adjusting the deck outside the conversation, open it in the editor.